A product manual assistant for industrial equipment sends a long, cached prompt with each question. Its developer notices that the requests he resends to a backup Claude model after a decline come with a cache write he did not plan for.

This is expected on the Claude API. A retry on a second model after `stop_reason: "refusal"` begins with a cold prompt cache, so the retry writes the prompt into that second model's cache. Having cached the prompt on the first model does not warm it.

Fallback credit addresses the expense, under one condition: it applies on models that return a token. Where his model does return one, he can redeem fallback credit and avoid paying for that cache write. For models that return no token, he should count the write as part of what a retry costs.